`hostPattern` is a source type in `strictKnownMarketplaces`, Claude Code's managed plugin marketplace allowlist, and it allows marketplaces by host. It suits an internal GitHub Enterprise or GitLab server, where it permits every marketplace without a separate entry for each repository. The required `hostPattern` field is a regex that matches anywhere in the marketplace host, so add `^` and `$` anchors to match the whole host:

```json
{ "source": "hostPattern", "hostPattern": "^github\\.example\\.com$" }
```